When a Claude API response stops at a limit, a Go program can have it continued. The Anthropic Go SDK gained this ability on 2026-12-22 in version 2.27.0: the caller sends the beta `resumption-2026-10-08` and turns on `resumption`. To set the time the server spends working on a request, the release provided `server_timeout_minutes`. Beta code that reads a refusal's fields needs a type check first, because 2.27.0 made the beta `stop_details` a union.